Wedding toasts from a speech-drafting app used to fit neatly within an output cap the developer had tuned on Claude Haiku 4.5. On Claude Haiku 5.5, some toasts are cut short and a few contain no text at all.

That cap is `max_tokens`, and two changes make the old value too small. First, Claude Haiku 5.5's tokenizer turns the same text into approximately 30 percent more tokens than Claude Haiku 4.5's, depending on content, so equivalent output might be cut off. Second, adaptive thinking is on by default and counts toward `max_tokens`. A Messages API request with a small limit can stop with `stop_reason: "max_tokens"` before any text appears.

There are two remedies. Raise `max_tokens` to leave room for thinking, or choose a lower effort level through `output_config.effort` so that Claude Haiku 5.5 thinks less.